A new hire at an agency on a Team plan opens claude.ai/code for the first time and is stopped by a form titled **Create your first cloud environment**. A friend at another company never saw any such form, and the new hire doesn't know what to type.

Both experiences are normal for Claude Code web onboarding on Team and Enterprise plans. A cloud environment is the configuration that a cloud session runs in, and onboarding aims to give a user with none an environment called **Default**, unless the organization has turned off personal environments. In some organizations, claude.ai/code creates **Default** without asking. In others the form appears instead. The new hire should leave the form's defaults unchanged and click **Create & finish**, which produces the same **Default** environment.